"No drift detected." is the whole report when a quiet week turns up no change beneath the on-call playbooks. When a flag is raised, Claude is told to propose rather than edit: it can suggest "re-run Discover for this binding," put forward a PR amending a reference file, or suggest "re-run the replay against post-change incidents" in line with the re-validation triggers in `eval/replay.md`. This proposal-only handling rests on rule 9 of Anthropic's On-Call Kit and is written into the Drift check of its `handoff` skill.